**Quantifying impact and requesting quotes in a Claude Cowork incident review**

Two requests in a Claude Cowork incident review prompt each serve a specific later use. "Quantify the impact" means asking how many customers were impacted and for how long, which forces a number you can bring to the conversation about SLA (service-level agreement) credits. "Ask for direct quotes" means explicitly requesting customers' own words, because the affected-customer voice is the part of the review that leadership pays attention to.